**True or false: `ant` CLI profiles and a self-hosted Claude Managed Agents server**

After a developer signs in with `cma-server-admin login`, the `ant` CLI has a profile named `cma-server` for the self-hosted Claude Managed Agents server. Test these four statements about it.

**1. "Passing or activating the profile guarantees that requests reach my server."**
False. The environment variable `ANTHROPIC_BASE_URL` has to be set to the URL used at login:

```bash
export ANTHROPIC_BASE_URL=https://cma.example.com
```

With the variable unset, `ant` can direct a request to `api.anthropic.com`, along with any key, secret, or other data inside it. Two known cases are `ant beta:worker` commands, which pay no attention to `--profile`, and other commands run after `ant auth logout`, which no longer use the active profile.

**2. "Once the variable is set, `--profile` still has a job."**
True. The variable gets `ant beta:worker` commands to the server. To use the login profile with other `ant` commands, pass `--profile cma-server`.

**3. "Making `cma-server` the default profile is a harmless shortcut."**
False for anyone who also uses Claude Code, which can then send the developer's token to the Claude API. A different profile has to be the default. Claude Code and `docker compose` also read `ANTHROPIC_BASE_URL`, so they stay out of the terminal where it is set.

**4. "If my worker sent its environment key to `api.anthropic.com`, setting the variable afterwards is the whole fix."**
False. The variable corrects where later worker commands go, but the key that was sent has to be replaced.